The pages that skills in Anthropic's small-business plugin build are operating tools rather than pitches, so they carry no hero, no illustration and no marketing copy. They are also meant to share one look, which a palette invented for a single skill would break, so all of them draw on the same set of design tokens. Both prohibitions, each with its reason, are listed under "What not to do" in the plugin's shared style file, `small-business/shared/artifact-style.md`.